A product manager writing requirements can use an agentic coding tool to explore the constraints of the codebase, and a designer can use one to turn mockups into working prototypes. Anthropic's view is that collaboration across functions becomes better informed as a result, while engineering work is not replaced. The article "How to scale agentic coding across your engineering organization" groups both examples under broader technical participation.